Text that can still be changed and layers that remain editable, rather than a flat image or an HTML page: this is the kind of result promised by one Claude marketplace listing. The work in question is on-brand presentations, sales collateral, and marketing assets, made by Claude on what the listing calls a real design canvas. The plugin making that claim is Moda, listed as "Moda - Slides and Designs."